**`console.url is not an https URL`: meaning and fix**

`console.url is not an https URL` is a message in the log of a self-hosted Claude Managed Agents server. It reports that `console.url`, the setting that lets risk detection emails link to the console, uses a scheme other than `https`. A value such as `http://agents.example.com` triggers it, and `https://agents.example.com` has the required scheme. Change the address to an `https` one, then restart the server.